**November 24, 2025: Claude Opus 4.5 and four tools for controlling tokens**

Anthropic launched Claude Opus 4.5 on November 24, 2025. The model was aimed at complex specialized tasks, professional software engineering and advanced agents. It brought step-change improvements in vision, coding and computer use, and its price was more accessible than that of previous Opus models. Four features for developers arrived on the same date, and each addressed a different place where an agent spends tokens.

*Tool traffic.* Programmatic tool calling launched in beta. With it, Claude calls tools from within code execution, which reduces latency and token usage in workflows that involve several tools.

*Tool catalogs.* The tool search tool, also in beta at launch, enabled Claude to discover tools dynamically and load them on demand from a large catalog.

*The response.* The effort parameter entered beta for Claude Opus 4.5. It controls token usage by trading response thoroughness against efficiency.

*The conversation history.* The Python and TypeScript SDKs gained client-side compaction. When an application uses `tool_runner`, the SDK manages conversation context automatically by summarizing it.

The first three are Claude API features, while client-side compaction was added to two SDKs and is tied to `tool_runner`. The beta labels did not last long. The effort parameter stopped requiring a beta header on February 5, 2026, when it also gained support for Claude Opus 4.6 and replaced `budget_tokens` for controlling thinking depth on new models. Programmatic tool calling and the tool search tool were available without a beta header on February 17, 2026.